**Building a RevenueCat project from nothing, in dependency order**

Starting a RevenueCat project from scratch means creating apps, products, entitlements, and offerings, and creating them in the correct dependency order. In Claude Code this whole setup can be automated once the developer states which platforms they target and which monetization model they use. Asking "help me set up RevenueCat from scratch" starts the agent that does it: Project Bootstrap, included in the RevenueCat plugin for Claude Code.